**What's the right way to fall back on Claude via `AnthropicVertex`? A teammate says the server handles it.**

Your teammate is describing server-side fallback, which is the feature behind the `fallbacks` parameter. Claude Models on Google Cloud (Google managed), the offering that the `AnthropicVertex` client connects to, doesn't support it. Requests sent to this offering can't depend on `fallbacks`, so the server won't be handling this for you.

Use the client-side fallback pattern in its place. If you're bringing over code written around the `fallbacks` parameter, treat that as one of the pieces to rework before you run it on Claude Models on Google Cloud (Google managed).